**`claude_science_managed_network_allowlist_enabled`**

The update type `claude_science_managed_network_allowlist_enabled` appears in the `updates` array of a `ClaudeOrganizationSettingsUpdated` activity in the Compliance API feed (`GET /v1/compliance/activities`). It records a change to the setting that places the network allowlist of the standalone Claude Science desktop app under the organization's management, instead of each member managing their own. Its `current_value` and `previous_value` are each a boolean or null.

```json
{
  "type": "claude_science_managed_network_allowlist_enabled",
  "current_value": true,
  "previous_value": false
}
```